**Who can link**

**Who can link** is a setting on the **Settings** tab of a Claude Console OAuth app. It determines who can sign in, and developers check it when preparing sign-up with Claude from a connector (beta). With **Test users only**, the developer adds their test users. With **Limited to your organization**, the developer can open the app to other people, but doing so can stop members who aren't test users from signing in until Anthropic approves it.